**We're about to ship a Zoom Video SDK app on Android, iOS, macOS, and Unity. My instinct is to pin down the backend token service before touching anything else. Does the Zoom plugin for Claude agree?**

It does. In the Zoom plugin's guide "Native Video SDK Multi-Platform Delivery", part of Anthropic's knowledge-work-plugins repository, step one of the recommended delivery model is to standardize the backend token service contract. The guide names what that contract covers: `sessionName`, `userName`, and role/claims. It also lists token claim changes that break only one platform among the failures to plan for ahead of time, and it puts a shared auth/token contract spec on its output checklist.